Each kind of claim in an earnings update report points to different documents through a numbered footnote with linked names. An illustrative metric footnote names "Q3 2024 10-Q, page 23" and "Q3 2024 Investor Presentation slide 8". A raised guidance range cites "Q3 2024 Earnings Call, November 7, 2024, CFO prepared remarks" along with the Q2 call of August 8, 2024, which gave the prior range. A revenue beat names the consensus source, its as-of date and the dated earnings release. These are the Citation Examples of the earnings-analysis skill in the earnings-reviewer plugin of anthropics/financial-services.